# Design note: monitoring the threads of a workflow run

**Context.** Our client watches Claude Managed Agents sessions (beta, header `managed-agents-2026-04-01`) that use workflow runs. A workflow is a program written by the primary thread's agent; in a run, the server executes it and creates session threads. The primary thread is the session-level stream, `/v1/sessions/{session_id}/events/stream`.

**Decision 1: track runs from the primary stream.** Every run thread sends `session.thread_created` there, carrying the run's `workflow_run_id`, which lets us group threads by run. Its `session.thread_status_running`, `session.thread_status_idle` and `session.thread_status_terminated` events arrive there as well, along with `workflow_run.*` events. Tool calls that need our client are cross-posted to this stream, as for any child thread.

**Decision 2: display prompts, never parse them.** A run thread's prompt is absent from the primary stream. It is the first `agent.thread_message_received` event on the thread's own stream, and the workflow wrote it. `from_session_thread_id` holds the primary thread's ID, while the API leaves `from_agent_name` unset, so our view must cope without a sender name. Because the API makes no guarantee about the prompt's text, no logic may depend on its wording.

**Decision 3: treat termination as completion.** We mark a run thread done when its `session.thread_status_terminated` event shows on the primary stream. We have no field for the thread's return value, because no event records the result that it handed back to the workflow.

**Decision 4: skip run threads in cleanup.** The server archives them itself, and a client cannot archive them while the run is open. Our cleanup job therefore passes over any thread that has a `workflow_run_id`.